**Where does `decision` go in the JSON for a Claude Code PermissionRequest hook? Top level?**

It goes one level down, inside `hookSpecificOutput`, beside a `hookEventName` of `"PermissionRequest"`. Here is a complete output that approves the pending tool call and rewrites its command to `npm run lint`:

```json
{
  "hookSpecificOutput": {
    "hookEventName": "PermissionRequest",
    "decision": {
      "behavior": "allow",
      "updatedInput": {
        "command": "npm run lint"
      }
    }
  }
}
```

In this example `behavior` grants the permission, and `updatedInput` becomes the tool's new input in full. Claude Code checks that new input against deny and ask rules before execution, and it doesn't take exit code 2 as a decision on this event.